**How to create a Claude Code plugin with /plugin-dev:create-plugin**

The plugin-dev plugin is Anthropic's toolkit for Claude Code plugin authors. It lives in the claude-plugins-official GitHub repository and advises on hooks, Model Context Protocol (MCP) integration, plugin structure and publishing to a marketplace. Its guided command, `/plugin-dev:create-plugin`, takes a plugin from scratch to completion in an end-to-end workflow similar to the feature-dev workflow.

Start the command with or without a description:

```bash
/plugin-dev:create-plugin [optional description]

# Examples:
/plugin-dev:create-plugin
/plugin-dev:create-plugin A plugin for managing database migrations
```

The workflow then proceeds through eight phases in this order:

1. **Discovery** establishes the plugin's purpose and requirements.
2. **Component Planning** determines which skills, commands, agents, hooks and MCP pieces are needed.
3. **Detailed Design** specifies each component and resolves ambiguities.
4. **Structure Creation** sets up the directories and the manifest.
5. **Component Implementation** creates each component using AI-assisted agents.
6. **Validation** runs plugin-validator and component-specific checks.
7. **Testing** verifies that the plugin works in Claude Code.
8. **Documentation** finalizes the README and prepares the plugin for distribution.

Be ready to answer questions, because the command asks clarifying ones at each phase. The relevant skills are loaded automatically. For AI-assisted agent generation the command uses agent-creator, and for checks it runs validation utilities such as `validate-agent.sh` and `validate-hook-schema.sh`. It also guides you through testing and verification.